**I haven't made the product yet, I only have a theme in mind for a poster. Can the Print on Demand Listings for Etsy plugin help at that stage?**

It can, through the skill named `find-pod-keywords`. This part of the Claude plugin finds Etsy keywords and tags for a print on demand (POD) design or theme, and it reports searches and competition along with them. Those figures are estimates. The skill is meant for planning: when a seller is working out a new T-shirt, mug or poster design, or looking for a POD niche. Since it accepts a theme as well as a design, your poster idea is the sort of input it is described as taking.